The `command` and `args` fields of an MCP server's configuration in Claude Code should refer to local scripts by absolute path. A relative file path in either field can make the server fail to start from some directories. Executables that are on your `PATH`, such as `npx` or `uvx`, are an exception and work as-is, with no absolute path needed.